To catch accidental edits, a sommelier app on Claude Opus 5.6 compares every outgoing Claude API request with the one it sent just before. The comparison reports no difference in the history, yet a retry gets the same 400 error as the first attempt.

The homemade comparison uses the wrong baseline. Claude Opus 5.6 is a model with preserved thinking, and such models record a fingerprint of each thinking block's prefix in the block's `signature`. The prefix is `system`, `tools`, and every earlier message. The API's prefix check compares what stands before a block now with what that block's signature recorded when Claude produced it. The previous request plays no part.

Two matching requests can therefore both fail if both carry an edit made after the block was produced. A useful comparison starts from the content that was sent when Claude wrote the block.